**Briefing: Google Search Console by PaidSync.ai**

Google Search Console by PaidSync.ai is a plugin listed in the Claude marketplace. It supplies Google Search Console skills for two audiences, site owners and SEOs (people who work on search engine optimization).

*What the skills cover.* The plugin's marketplace listing names four areas of work:

1. **Missing pages.** The skills look into why pages are not on Google.
2. **Declining clicks.** They identify which queries and which pages are losing clicks.
3. **Too few clicks for the ranking.** They find pages that earn too few clicks for their rankings, and this analysis comes with title and description fixes.
4. **Site files.** They include a check of the sitemap and of robots.txt.

The second and third areas both concern clicks, but they ask different questions. One asks where clicks are being lost, and it covers queries as well as pages. The other compares a page's clicks with its ranking, and it is the area that the listing pairs with fixes to titles and descriptions.

*Where the data comes from.* The listing describes two ways of working. A user can work from their own Search Console exports, or they can work live through the PaidSync connector, which is bundled with the plugin.